Port `8080` is where a Claude apps gateway container accepts connections unless `listen.port` is set to a different value. The container gets its secrets through environment variables and its configuration through a file mounted read-only at `/etc/claude/gateway.yaml`. The container command that loads that file and starts the gateway is:

```bash
claude gateway --config /etc/claude/gateway.yaml
```